Complex re-prediction (step 3) dominates run time in binder-gauntlet, Anthropic's binder design workflow in the `life-sciences` repository, at roughly 10–60 seconds per complex per seed. The step catalogue therefore advises screening cheaply first, with one fast predictor and one seed over the whole batch, and then spending extra seeds and the slower predictors only on what survives. It also notes that the alignment-based and diffusion-based predictors are the ones that need larger GPU cards and more host memory.